Interceptors in the Claude API Java SDK release for API version `2026-10-21` receive requests that already carry the default `anthropic-version` header, which tells the Claude API which version to use. The client adds it before they run. Under v2 the backend attached the header after interceptors had finished, so they never saw the default. An interceptor that wants a different version therefore has an existing value to replace, and `putHeader` would add a second one.

```java
request.toBuilder()
    .replaceHeaders("anthropic-version", version)
    .build();
```